With an hour left before sharing results for a restaurant-menu translator on the Claude API, the developer's to-do list still holds two items: a progress graph and a view showing two run conversations next to each other.

Neither is required. On a results page beyond `report.html` for an eval hillclimb on Claude Platform, where each round tries a change and scores it, both are optional. A chart may be left out, and one that is drawn plots only what was tried each round, in order. A side-by-side transcript view is an extra, built when the user asks for it. By default transcripts stay as links because inlining them bloats the page, and test-split (held-out) transcripts are never embedded. Nobody requested the view, so the developer shares the variant and case tables alone.